**Q: I have several real past examples of the task. Does launch-your-agent hold most of them back for testing? And what if someone has none?**

Yes, it holds them back. In Anthropic's launch-your-agent skill for Claude Code, the founder's real past cases form the golden set used for evals. Case 1 is the build input and the rest are held back. The rubric serves as the grader for each run.

A founder with no past cases still ends up with one, since today's verified output is saved as case 1 at close. The evals also matter after launch: they are re-run before a new version of the Claude Managed Agents agent is promoted to the deployment.